**`policy_mode: layered` in the Claude apps gateway**

`policy_mode: layered` in the Claude apps gateway changed in Claude Code 2.1.321, released November 9, 2026. Under it, managed MCP (Model Context Protocol) servers began to add up over every matching policy, and a policy with `match: {}` counts among them. The release carried a warning for existing setups: a gateway already on layered mode serves more MCP servers after the upgrade.

```yaml
policy_mode: layered
```